# Support reply: "My second request on a message thread is rejected"

Thanks for the request bodies. Your first call created the thread correctly, and the trouble is in the follow-up. Message threads are a beta feature of the Claude Messages API in which the server keeps the conversation for a short time, so a follow-up, called a continue request, has different rules from a stateless call. This is what you sent:

```json
{
  "system": null,
  "messages": [
    {"role": "assistant", "content": "Lisbon is mild in April."},
    {"role": "user", "content": "And in October?"}
  ],
  "thread": {"type": "continue", "previous_message_id": "<id of response 1>"}
}
```

(I have left out `model` and `max_tokens`, which were fine.)

Two things need to change.

First, delete the `system` key. Both `system` and `tools` belong on create requests, and a continue request containing either gets a 400. Setting the value to `null` does not count as leaving it out.

Second, drop the assistant message. The thread already holds Claude's reply, and a continue request that opens with the previous response returns an error. In a chat, the new messages usually begin with the next `user` turn:

```json
{
  "messages": [{"role": "user", "content": "And in October?"}],
  "thread": {"type": "continue", "previous_message_id": "<id of response 1>"}
}
```

For turn three, point `previous_message_id` at the `id` of response 2. An `id` accepts a single continuation, and threads only grow at the end, so always use the latest one.

Your HTTP wrapper also seems to attach the beta header `message-threads-2026-08-12` to the first call only. It has to be on every request of the thread. The endpoint remains `POST /v1/messages` and the response is the usual message, so your parsing code can stay as it is.